**`gateway` and its `format` setting**

`gateway` is the `inference.provider` value for routing a self-hosted Claude Managed Agents server through your own model gateway. The gateway's `format` setting determines what agents get. With `anthropic-messages`, `web_search` and `web_fetch` are supported, and the server accepts fast mode by default for Claude Fable 5.2, Claude Opus 5.5, and Claude Opus 5. Any other format drops both web tools with no error and leaves fast mode off, unless `fast_supported` is `true` for a model the provider serves in fast mode. Whatever the format, omit `async_tools` (`asyncTools` in Java and PHP, `AsyncTools` in C# and Go) at session creation.